New models come out often, and their public scores reveal little about how they will do on your particular work. To find out within minutes whether a new release is better at what matters to you, you need a measurement that you can repeat on your own tasks. Claude Academy's answer, in its beta course "AI Fluency for Scientists," is a small personal benchmark built from your own work.